When a material gap with a deadline needs escalating, the GC (general counsel) is the person who receives it. Alerts filtered to a particular area go to privacy or product counsel, and the work of maintaining the watchlist, triaging gaps and coordinating policy updates belongs to compliance or regulatory counsel. These three roles are the intended users of regulatory-legal, the Regulatory Counsel Plugin that Anthropic publishes in its claude-for-legal repository to compare new regulations with a policy library.